**`betas` as a list in Python, TypeScript, Ruby, PHP and C#**

`betas` (`Betas` in C#) takes a list of beta names in these five Claude SDKs, with each experimental feature as its own element. Only the surrounding syntax varies, and the SDK sends the resulting `anthropic-beta` header.

Python:
```python
betas=["feature1", "feature2"]
```
TypeScript and Ruby:
```typescript
betas: ["feature1", "feature2"]
```
PHP:
```php
betas: ['feature1', 'feature2']
```
C#:
```csharp
Betas = ["feature1", "feature2"]
```